**Pausing long replies with or without streaming**

A small game studio produces lore books with Claude in two ways. Writers watch text arrive live in an editor, and a build script requests whole chapters and waits for the finished reply. Both paths sometimes stop mid-chapter, and the lead programmer assumes that only the live path could ever pick up again.

Resumable Messages on Claude Platform covers both paths. A request that enables the feature can pause whether it streams or not, so the build script doesn't need to be rewritten around streaming. The feature uses the beta header `resumption-2026-10-08`.

Resumable Messages is in beta. Anthropic provides it under the studio's agreement with Anthropic, such as the Commercial Terms of Service, and under the Beta Services section of the Service Specific Terms.